**Q: I'm Owner on the Google Cloud side. Is anything needed on the Anthropic side to offer EFS?**

Yes. The Owner role covers the Google Cloud project only. Offering Enterprise Frontier Safeguards (EFS, in beta) to your customers on Claude models on Google Cloud (Google managed) also takes an Anthropic organization that meets these conditions:

- It exists on the Claude Console at platform.claude.com.
- It was created as a company.
- It wasn't created through Google Cloud Marketplace.

Your own role matters too: whoever performs the setup has to be an Organization Admin in that Anthropic organization. If the only organization you have came through Google Cloud Marketplace, it doesn't satisfy the prerequisite.